The `organization_id` argument in the provider block of the Anthropic Terraform provider (beta) pins a configuration to one organization. On every plan, the provider verifies that the credentials in use belong to that organization, and it refuses to proceed when they do not. The value can come from a string variable:

```hcl
variable "organization_id" {
  type = string
}

provider "anthropic" {
  organization_id = var.organization_id
}
```